Suppose a Model Context Protocol (MCP) server won't let Claude Code set up OAuth automatically. You register an app in its developer portal, keep the client ID and secret, and, if a redirect URI is requested, enter `http://localhost:PORT/callback` with any available port. Remove an existing entry with `claude mcp remove <name>`, then add the server with the credentials and that same callback port:

```bash
claude mcp add --transport http \
  --client-id your-client-id --client-secret --callback-port 8080 \
  my-server https://mcp.example.com/mcp
```

Finish by logging in through the browser from `/mcp`. This setup is called using pre-configured OAuth credentials.